View-only access in Claude Platform's Verification Portal, announced by “You have view-only access here”, leaves you without a **Link account** button. To get the cloud account linked, turn to someone who is an admin of all the organizations linked to yours in the portal, or contact Anthropic support. Changing to a different organization just to make the button appear is a mistake, because you can't move the resulting link later.